# Decision Guide: When deposition-prep Stops, Branches or Asks

The deposition-prep skill, in the litigation-legal plugin of Anthropic's claude-for-legal repository, sets several decision points for Claude while it builds a deposition outline.

**Is the matter in the log?** Check `~/.claude/plugins/config/claude-for-legal/litigation-legal/matters/_log.yaml` for the matter slug.
- If it is there, work proceeds.
- If it is missing, Claude is to refuse. The scripted reply includes: "Run `/litigation-legal:matter-intake` first so the conflicts check runs and the matter workspace is set up." The gate is labeled unbypassable, and intake is what runs conflicts and creates the log row.

**Has the witness's posture been identified?** The four postures are adverse/hostile, friendly/your own, neutral third-party and corporate representative. No question is to be drafted until one is identified, since posture determines question form, the handling of documents and the use of impeachment material.

**Which rules govern this deposition?** Claude is told to research them for the forum and witness type, citing primary sources. The skill names FRCP 30 or its state equivalent, local rules, and the judge's standing orders on depositions, and it rejects a one-size prep structure.

**Did the research tool return enough?** If Westlaw, CourtListener, Trellis, Descrybe or the firm's platform, whichever is configured, yields few or no results for the forum's deposition rules or a cite needed for impeachment, the "no silent supplement" rule applies. Claude reports the findings, stops, and asks the user to choose:
1. Broaden the search query.
2. Try a different research tool.
3. Search the web, with results tagged `[web search — verify]` and checked against a primary source before relying on them.
4. Leave the `[UNCERTAIN]` marker and stop.

Filling the gap from web search or model knowledge without asking is prohibited, because accepting lower-confidence sources is a lawyer's decision.